**Q: Doesn't turning on Ultracode in Claude Code lock me into xhigh effort?**

It used to force xhigh, but Claude Code 2.1.284 (September 28, 2026) separated the two. Ultracode became its own toggle inside `/effort`, stopped forcing xhigh effort, and stayed on at whichever effort level you chose. You can flip it with Tab in the `/effort` slider or use the command form `/effort ultracode [on|off]`:

```
/effort ultracode on
/effort ultracode off
```

The Claude Code VS Code extension got the matching change in the same release: an Ultracode on/off switch under the Effort slider, which replaced the slider's Ultracode stop. There, the model pill showed "· Ultracode" at any effort level.